**I figured Anthropic's built-in document Skills fire automatically, but my custom Skill has to be called explicitly in each message. Is that right?**

That is a mistaken assumption. Pre-built Agent Skills (Anthropic's Skills for PowerPoint, Excel, Word and PDF) and custom Skills (the ones you create) work the same way. Once a Skill of either kind is available in your environment, Claude uses it automatically when it is relevant to your request.

Two conditions matter, and neither depends on who wrote the Skill. The Skill has to be available in the environment, and the request has to be one for which it is relevant. Claude judges that by matching your request against the Skill's `description`.